**Deterministic tool ordering in MCP**

Deterministic ordering, in the Model Context Protocol (MCP) version 2026-07-28, means that a server returns its tools in the same order across requests as long as the underlying set of tools has not changed. Servers SHOULD follow it when listing tools through `tools/list`. It brings two benefits: clients can cache the tool list reliably, and LLM prompt cache hit rates improve when the tools are included in the model's context.